`retrieve`, used with no sub-resource in front of it, fetches information about the Anthropic organization itself from the Claude Admin API. The underlying request is `GET /v1/organizations/me`. The Python SDK calls it directly on `client.beta.organization`, and the `ant` CLI separates it from the prefix with a space instead of a colon.

```python
org = client.beta.organization.retrieve()
```

```bash
ant beta:organization retrieve
```